`/privacy-legal:dsar-response` is the command in the Claude for Legal `privacy-legal` plugin for handling a data subject access request (DSAR). It walks the user through five steps in order: classify, verify, locate, exemptions, draft. In practice this means identity verification, a walk through the team's systems, a look at exemptions and a response draft. The list of systems comes from the plugin's config CLAUDE.md.

```
/privacy-legal:dsar-response
```